A paralegal at a small firm keeps her client files in LawY and does much of her drafting and thinking in Claude. She is tired of switching between the two windows and wants to know whether she can reach her case files from the conversation itself.

The answer is LawY, a plugin listed in the Claude marketplace. Its listing describes it in one line: "Efficiently work with your legal matters and documents from within Claude." With it, she can work with her LawY matters and the documents in them directly from Claude.

To get it, she opens the LawY page in the marketplace at https://claude.com/marketplace/plugins/lawy and selects "Add to Claude", which opens in a new tab.